Seeding a memory store, the location where Claude Fable 5 keeps lessons for future runs, can be delegated to the model itself. A bootstrap prompt has it review existing session history, with `[X]` replaced by the notes location:

```text
Reflect on the previous sessions we've had together. Use subagents to identify core themes and lessons, and store them in [X]. Make sure you know to reference [X] for future use.
```

The prompt assigns the search for themes and lessons to subagents and ends by directing the model to consult the store later.